**Telling Claude what to do with a PDF**

Getting a one-sentence summary of a PDF from Claude takes two pieces of input: the file and the instruction. Both go into a single user message sent through the Claude API, as two items in a list of content blocks. The PDF is placed first as a `"document"` block, and the request comes after it as a `"text"` block. In this Python example, `file_bytes` is the PDF encoded as a base64 string.

```python
[
    {"type": "document", "source": {"type": "base64", "media_type": "application/pdf", "data": file_bytes}},
    {"type": "text", "text": "Summarize the document in one sentence"},
]
```